**Leftovers from a failed setup Job or a finished CronJob**

A failed setup Job can leave pods behind after a compromised Claude Enterprise MCP tunnel is stopped with the Helm commands, and on Argo CD a CronJob's finished pods can linger as well. Neither requires a rerun. Every other tunnel pod shown by `kubectl -n mcp-tunnel get pods` does: repeat the stop commands. The tolerated ones are `mcp-tunnel-setup` pods, only until you delete the stored credentials, and, on Argo CD alone, finished pods of `mcp-tunnel-cert-renew`.